**Porting Claude Agent SDK options between languages**

When an agent built with the Claude Agent SDK moves from Python to TypeScript, underscores in option names give way to capital letters: `system_prompt` becomes `systemPrompt`, and `fork_session` becomes `forkSession`. An option made of one word needs no renaming, which covers `sandbox`, `effort`, `resume`, `plugins`, `skills`, `hooks` and `agents`. The containing object changes too. Python code builds a `ClaudeAgentOptions` with snake_case fields, while TypeScript code supplies an `Options` object with camelCase fields.